**Q: I just finished creating my first Claude Tag bundle and assumed it would be live across Slack by default. Nothing has changed. What did I miss?**

A new Claude Tag bundle applies nowhere until you add places to it. A place is one of four things: **Slack** (every connected workspace and channel), a workspace, a channel, or a group of channels matched by name.

You can add a place from either side at `claude.ai/admin-settings/claude-tag`. Either open the bundle's page on the **Bundles** tab and use **Where it applies**, or open a workspace's or channel's page on the **Channels** tab and add the bundle there. An Owner or a Claude Tag admin can choose places, but matching channels by name needs an Owner. Test the result in a new top-level thread.